**Q: Okay, code and metrics make sense to me, but is there any point in connecting the rest, like Jira, our wiki, flags and the status page, to claude-tag-oncall?**

Each adds something specific, according to the claude-tag-oncall README. Tickets (Jira, Linear) show tickets opened from incident threads and their status, so "Open items" link to something that tracks them. Runbooks and docs (Notion, Confluence, Google Drive) provide the team's own first checks and mitigation steps instead of generic ones. Feature flags (LaunchDarkly or similar) reveal flag flips near onset, along with the fastest-to-undo mitigation when one lines up. A status page shows what customers have already been told, plus upstream vendor status for answering "is it us or them".